An owner of a kitchenware shop has two fears about letting an AI talk to her customers. It might quote a price she doesn't charge or describe a pan she doesn't sell, and it might pressure people into buying extras they don't need.

Anthropic addressed both concerns in the shopping agent of its commerce blueprint, a reference implementation of a Claude-based assistant that sits in a store's app or website. The agent features guardrails, constraints on what it does, designed to keep prices and products tied to actual catalog data. Anthropic also says the agent avoids manipulative upsell patterns.

The blueprint includes an integration point for the catalog. Once her shop's catalog is connected, the guardrails are designed so that the items and prices the agent presents come from that data.